**I've got about fifteen browser tabs of shoulder exercises open and no actual plan. Can Claude turn this kind of thing into something usable?**

Yes. Claude in the desktop app can research exercises for a specific need, such as physical therapy, general fitness, injury recovery or flexibility, and structure what it finds into a routine. On a Mac with the "Read and Write Apple Notes" desktop extension connected, it saves that routine directly to the Apple Notes app. You end up with one organized program to check during workouts in place of advice stitched together from several websites. Claude's research does not replace medical advice, so if the shoulder is injured or painful, show the routine to your doctor or physical therapist before you start.